"Which of these events do I actually need?" asks a developer at a bike-sharing operator, scrolling through activities pulled from the Activity Feed of Claude's Compliance API. She is building a history view of who vouched for which security control, and she expects separate event types for creating, editing and removing.

One type covers them all: `org_security_control_attestation_updated`. An attestation is the organization's recorded value for a security control on the Security posture page. An activity of this type records that someone recorded the attestation, changed it, saved it again, or cleared it, or that it ended automatically.

Her Python history view can therefore select on a single `type` and read the `action` field to learn which of those things happened:

```python
history = [
    a for a in activities
    if a.get("type") == "org_security_control_attestation_updated"
]
```